**Q: Web search and MCP connector tools run on Anthropic's side, so I figure they're a black box in tracing. Any way to time them?**

They show up as spans. With OpenTelemetry API tracing on the Claude API, a Messages API request that creates a message gets an API span, and the API adds children under it. There is an `anthropic.model_request` span for each model request, and a tool span for each use of a server tool or an MCP connector tool that the API runs.

A web search, for example, appears as `anthropic.tool_use web_search`. Spans include timing even in the default Metadata only mode, so you can see how much of a slow request went to the model and how much went to the tool.